Gamma is described in its Claude Marketplace listing as "an AI content creation platform for visual communication at scale." A user starts by describing what they want to communicate. Gamma's proprietary AI storytelling engine then creates the content, which the listing says looks professionally designed, on brand and ready to share.